Dividing batch work between Claude Haiku 4.5 and Claude Opus 5 earns an organization no extra batch capacity, because batch limits on the Claude API are shared across all models. Both workloads count toward the same requests per minute limit and the same cap on batch requests (the parts of a Message Batch) in the processing queue at once. Neither workload has to watch for a ramp limit, the cap on growth in token usage. These are the rules of the Message Batches API, which has its own rate limits and isn't subject to ramp limits.